**Running Claude Code without `bedrock:GetInferenceProfile`**

`bedrock:GetInferenceProfile` lets Claude Code on Amazon Bedrock resolve an application inference profile ARN to its foundation model and select the matching request shape. A token that lacks it doesn't break requests: Claude Code recovers automatically by retrying once with the alternate shape. The cost is an extra round-trip for each new model, and granting the permission removes that retry. Deployments that use `AWS_BEARER_TOKEN_BEDROCK` meet this most often, since the token's policy is typically narrower than a full IAM role.